**No root on this Linux server. Claude Science stops with `Sandbox unavailable: socat is required for Linux sandbox networking`. If I approve my own socat, am I good?**

Only partly. The message from `claude-science serve` means socat isn't installed in a system folder, and the Claude Science desktop app (closed; Claude Science is now in Claude) doesn't search your PATH for it. Approving your own copy without administrator access lets the app start. Until socat is in a system folder, though, code that Claude runs has no network access, and environment setup fails with `Package downloads are being blocked by network policy`.

The full fix is the distribution's package command, which needs administrator access. On Fedora or RHEL, for example:

```bash
sudo dnf install -y curl bubblewrap socat
```